**Q: I manage a sales team and I'm curious what IDC's reps actually get out of Claude. Is it writing their emails or something?**

The sales use that Anthropic's October 28, 2026 article described is deal triage. IDC's sales team ran a tool built with Claude that reads an export from the company's CRM. In minutes, the tool tells each rep which of their deals have stalled and which are worth chasing. Its input is that CRM export, and its output is specific to each rep's own deals. Sales was one of several IDC teams, along with engineering, product and marketing, that the article said used Claude daily.